A teammate uploaded a document to the Claude Files API and passed along only its name. Metadata lookup, download and deletion all want an ID string, so the ID has to be found first. The TypeScript SDK (0.119.0 or later) provides it through `client.files.list()`: iterate the stored files, compare `f.filename`, and hand `f.id` to the per-file method.

```typescript
for await (const f of client.files.list()) {
  if (f.filename !== "report.pdf") continue;
  const meta = await client.files.retrieveMetadata(f.id);
  console.log(meta.filename, meta.size_bytes);
}
```

The same `f.id` works for `client.files.download` and `client.files.delete`.